A vendor that serves Claude through a cloud platform and wants its customers to apply to Anthropic for zero data retention (ZDR) still needs an organization on the Claude API, since user profiles and enrollment links come from there. Access may also require setup by the vendor's account team. For that reason, reaching out to the account team comes ahead of accepting the Platform Zero Data Retention terms.